Even with Claude Code's Bash sandboxing on, some programs keep your full level of access instead of running under the sandbox's operating system limits. Among them are command hooks and local MCP servers, which Claude Code leaves outside the sandbox with whatever access you yourself have. Any command you choose to exclude from sandboxing sits outside the sandbox too, and these are not the only programs and commands that do.